A developer who wants to create a full-stack app with Lovable's AI-powered app builder, revise it, put it online and keep managing it can do all four from inside Claude Code. The connection between the two products is a plugin named Lovable, found in the Claude plugin marketplace on claude.com. Its listing summarizes the purpose in one line: "Build, run and grow real apps from Claude with Lovable."